**Q: If I change our jurisdictions from inside the AI Governance plugin, that carries over to the other claude-for-legal plugins too, correct?**

Correct. Jurisdictions belong to the shared profile, along with company name, industry, practice setting and stage. The `/ai-governance-legal:customize` skill in Anthropic's claude-for-legal repository tells Claude to write changes to those fields to the shared file:

```
~/.claude/plugins/config/claude-for-legal/company-profile.md
```

Claude is also instructed to note the reach of the edit: "This change affects all 12 plugins — any plugin that reads your jurisdiction footprint now sees [new value]." Here `[new value]` stands for whatever you entered.